Needing just one more host next to a running Docker Compose install of a Claude Enterprise MCP tunnel calls for the Add a host procedure, in which the first host's files are copied. The full setup isn't followed in that case. A further install of the same tunnel works differently: the Owner skips **Create tunnel** in claude.ai, goes to the existing tunnel's page, and creates a new connect token named for that install.